No account and no API key: those are the credential terms stated for reading blockchain data from more than 60 EVM chains inside Claude. A user can have Claude check a wallet's balance or fetch a transaction by hash without supplying either one. The claim comes from the Claude marketplace listing for the Etherscan connector, which reaches its data through the Etherscan API V2.